**Q: I've been assuming Zoom's free Basic user type can't host at all. Is that right, and what numbers do the types use?**

That's not quite right, because a Basic user has limited hosting. The type that cannot host is None. The Zoom plugin's "User and Meeting Creation Chain" guide (anthropics/knowledge-work-plugins on GitHub) lists four Zoom user types by numeric value:

| Type | Value | Description | Can Host? |
|---|---|---|---|
| Basic | 1 | Free user | Limited |
| Licensed | 2 | Paid license | Yes |
| On-prem | 3 | On-premise deployment | Yes |
| None | 99 | No license | No |

Licensed (2) and On-prem (3) users can both host. The guide's complete provisioning example creates a Licensed user, type 2, before scheduling that user's meeting.